**Where do code artifacts live in the Compliance API?**

*I'm building a per-chat view of everything from claude.ai. Markdown drafts show up on the messages, but code artifacts are nowhere to be seen.*

They come from a separate endpoint, List code artifacts. An artifact that Claude creates in a claude.ai chat can be a code artifact, recognizable by the ID prefix `cart_`, and those are not included in the `artifacts` array that Get chat messages returns. The catch for your design is that the List code artifacts results do not identify the chat that each code artifact came from, so that list can't place them in a per-chat view. Show them as their own collection. The Compliance API's chat endpoints are limited to Claude Enterprise organizations.